**Porting a "decide later" step from TypeScript**

Kenji's team is moving a deployment assistant from the TypeScript Agent SDK to Python. In the old code, a hook that ran before a tool call could put off the decision about that call, and the application picked the call up from the result. Kenji wondered whether he would have to rebuild this himself.

The Claude Agent SDK for Python gained the same capability in version 0.1.74. That release added support for the `"defer"` decision in `PreToolUseHookSpecificOutput.permissionDecision`, which a PreToolUse hook sets in its output. It also added a `DeferredToolUse` dataclass, found on `ResultMessage.deferred_tool_use`. Together they brought parity with the TypeScript SDK's deferred tool use round trip.

In the port, Kenji's hook sets `permissionDecision` to `"defer"`, and his application reads `deferred_tool_use` from the `ResultMessage`.